"Score went up again," reads the sixth commit message in a row on a garden-planning assistant that uses the Claude API. Each time, the developer edits the prompt, reruns his tests and keeps whatever scores higher. Beta users say the planting advice feels the same as it did a month ago.

This loop is called a hillclimb: repeated rounds of changing a prompt or configuration and keeping what improves an eval score. It depends entirely on the eval being sound. Claude Platform's eval guidance warns that a hillclimb over a broken eval multiplies the misdirection. Each round "improves" an artifact of the eval, and nothing real gets shipped.

The fix is to pause the loop and run an eval health audit on the cases, harness, metrics, grader and signal. That audit belongs before round 1 of any hillclimb, so he restarts the climb only after it is done.